An HR coordinator is designing instructions for Claude that must handle several kinds of staff message. He wonders how to get the right rules applied to each request, and what should happen when a request fits none of them.

The internal-comms example on Anthropic's Agent Skills page gives a pattern. Its SKILL.md, the Markdown instruction file of a skill, sets out three steps. Claude is told first to identify the communication type from the request. Next it is told to load the appropriate guideline file from the `examples/` directory. Finally it is told to follow that file's specific instructions for formatting, tone and content gathering.

A fallback covers the leftover cases: "If the communication type doesn't match any existing guideline, ask for clarification or more context about the desired format." The coordinator can copy this structure for his own skill.